`resolution_reason` is an optional string on the `claude_security_finding_updated` activity returned by the Compliance API endpoint `GET /v1/compliance/activities`. It gives the categorized reason a Claude Security finding was resolved: `"false_positive"`, `"accepted_risk"`, `"fixed"`, `"duplicate"` or `"other"`. The field is set only when the activity's `action` is `"resolved"`.

```json
{
  "type": "claude_security_finding_updated",
  "action": "resolved",
  "resolution_reason": "fixed"
}
```

This excerpt leaves out the remaining fields, such as `finding_id`.